**Adjusting data sharing from Anthropic's main website**

Someone browsing anthropic.com who wants to decide how and when their personal data is shared or used should look at the footer of the site. The control is there, reached by clicking "Terms and policies > Privacy choices". Cookies that Anthropic classes as necessary, which cover basic functions such as authentication and security, are not open to refusal.